Typing an ordinary request, "Review the changes in src/api/users.js", is enough to get a prioritized review in a usage illustration from the plugin-structure skill of Anthropic's plugin-dev plugin. The sample review flags a SQL injection vulnerability at line 45 as CRITICAL and missing error handling at line 67 as HIGH, then suggests caching user data at line 23 with MEDIUM priority. Each item carries a short explanation. In this illustration, which belongs to the skill's standard plugin example, the agent is selected automatically: it is code-reviewer, from the example `code-quality` Claude Code plugin.